# Troubleshooting non-text output from Claude Agent SDK custom tools

These entries cover custom tools written with `@tool` (Python) or `tool()` (TypeScript) in the Claude Agent SDK, where the handler returns blocks in the result's `content` array.

**An audio block vanished and a warning appeared in the logs.** This is how the Python SDK treats audio: the block is dropped from the tool result and a warning is logged. The TypeScript SDK keeps the audio by saving it to disk, and Claude gets a text block with the saved file's path.

**A resource link showed up as plain text.** That is expected. Each `resource_link` block is converted for Claude into a text block that lists the link's name, URI, and description.

**The application can't find the links the tool returned.** The location depends on the language. TypeScript applications read the `resourceLinks` array, found in the `tool_use_result` field of the user message. Python applications using an `@tool` handler take the links from the text blocks of the tool result.

**An image block needs checking.** Compare it against the three fields it should have:

| Field | Expected value |
| :- | :- |
| `type` | `"image"` |
| `data` | A string of base64-encoded bytes, with no `data:image/...;base64,` prefix |
| `mimeType` | A required string, for example `image/png`, `image/jpeg`, `image/webp`, or `image/gif` |

If the value in `data` came from a data URI, strip the prefix so that only raw base64 remains, and confirm that `mimeType` is present.